It's release week at a fintech company, and automated reviews have stopped because a budget ran dry. The admin, Marek, has to choose between waiting and acting now.

What he does depends on what ran out, and every fix for Claude Code Review's organization-wide budgets is on one page, claude.ai/admin-settings/usage. If it is the Code Review spend limit, the monthly limit set for the Claude Code Review service, it resets at the start of the next billing period, and reviews resume sooner if he raises it. If it is the organization's overall monthly spend limit for usage credits, he raises that on the same page. If the usage credits balance is empty, he adds credits there. Running out of any one of the three is enough for reviews to be skipped.